`order_by=time` turns the output of Claude Platform's Usage and Cost Analytics API (beta) into a time series, provided `time_bucket_width` is set. The newest bucket comes first, and adding `order=asc` puts the oldest first. Buckets that are empty get no row. More generally, `order_by` decides how rows are ranked, with the largest at the top.

```
GET /v1/organizations/analytics/usage?starting_at=...&ending_at=...&time_bucket_width=1d&order_by=time
```